**I've fixed the files for two plugins in a `manual` marketplace. One belongs to the org and one belongs to a colleague. I can push both through the API, right?**

Only the first one. In a `manual` marketplace, the plugin's owner determines where a new version gets stored.

For the organization-owned plugin, upload a version through the Plugins API. Check first whether the plugin is pinned, meaning that its served version (the one members get) changes only when someone chooses it. If it is not pinned, members can lose the plugin after the upload, because a content scan can withhold a version.

Your colleague's plugin is member-owned, and the Plugins API cannot upload to it. Its owner stores new versions in claude.ai, so hand the corrected files to your colleague.